**Our team has years of code on Zoom Phone's old call logs, and I was about to add a feature on top of them. Any reason not to?**

The Zoom Phone preflight runbook advises against it. That checklist, part of the partner-built Zoom plugin in Anthropic's knowledge-work-plugins repository, states in its "Confirm Migration Posture" step: "Do not build new features on legacy v1 call logs." It pairs that rule with two things to verify in existing code. First, webhook consumers should be ready for `call_element` event names and fields. Second, a field-mapping adapter, meaning a layer that translates between the old and new payload shapes, should exist. The runbook names missing v2/v3 field mapping as the likely cause when a data pipeline breaks after an endpoint or event upgrade.